**A delivery-health dashboard needs new field paths**

Marek, a site reliability engineer, has a Ruby dashboard showing when each telemetry destination last delivered successfully or failed. It uses the beta resource and reads the values directly under `delivery_health`. He plans to upgrade.

Version 2.22.0 of the Anthropic Ruby SDK (2026-12-16) added support for telemetry destinations outside beta and removed deprecated fields from the beta resource. That beta resource stopped sending a beta value by default and has the same fields as the generally available API.

Marek reads the three values one level deeper:

```
delivery_health.traces.last_error
delivery_health.traces.last_error_at
delivery_health.traces.last_success_at
```

His teardown script changes too, because the API's response to a delete has `telemetry_destination_id` instead of `id`. Staying on the beta resource does not preserve the old fields.